**What are "file checks" in Claude Enterprise, and how much can I lean on them?**

File checks are a beta part of Inference hooks, the feature in which Anthropic asks your organization's AI security server for an allow or deny verdict. They apply to files that members upload on claude.ai. With **Check files** on, a `file` event fires for each covered file before it's stored. Your server receives the file's details, and it gets the whole file only if an Owner turns on **Send file content**.

Coverage is partial. Some uploads aren't checked, and file checks don't cover every way that content reaches Claude. Their reach is narrower than that of prompt checks, which apply to governed requests across all Claude products in the organization.